At a payments startup, only two veteran engineers know how to tell whether a new release made things worse, and a junior release manager dreads the overnight deploys when neither is awake.

Anthropic's case study shows how Carvana's customer verification team moved that knowledge out of people's heads. The team wired Claude Tag into the Slack channel where software releases and errors already land. Every release gets checked automatically against a baseline from the hour before it shipped, comparing errors, warnings, and log volume, with no one asking. The comparison logic lives as a skill in the team's own repo, next to the runbooks and the notes for each alert. Knowledge that used to sit with a couple of senior engineers is now in version control and applied the same at 3 a.m. as at noon.